The AI Fluency for pK-12 Train the Trainer kit on Claude Academy is made up of three pieces: the deck, the facilitator guide, and the learner workbook. Those three together are the full kit. The first two are for the trainer, and the workbook is passed on to the people being trained.